"We only have one deployment, so there's plenty of headroom," says a developer at a board-game publisher. The Helm release that connects Claude to the rules-lookup server was installed with defaults, and a second one with different certificates is about to join it.

There is room for exactly one more client. A Claude Enterprise MCP tunnel should stay within three tunnel clients, counting pods and hosts over every install, and a single default Helm install already has two. A second install with two of its own would make four, and one client can then be refused.

For this certificate option change, the developer sets the second install's `gateway.replicaCount` to `1`, bringing the total to three. After the first install is gone, that value can optionally be raised to the first install's count and applied.